A developer has been pasting his server address into an online hash tool and counting off 32 characters by hand to get the origin that Claude expects for his chart interface. One Node command produces the whole value.

The value is `ui.domain`, the sandbox origin of an MCP App (interactive UI that an MCP server renders inside a Claude conversation). For Claude it is the first 32 hex characters of the server URL's SHA-256, followed by `.claudemcpcontent.com`. He replaces `https://example.com/mcp` with his server URL and runs:

```shell
node -e 'const yourServerUrl = "https://example.com/mcp"; console.log(require("crypto").createHash("sha256").update(yourServerUrl).digest("hex").slice(0,32) + ".claudemcpcontent.com")'
```

Run unchanged, the command prints `c3d80a4ed901ee05b21755a88273b4a4.claudemcpcontent.com`. The output for his own URL goes in `_meta.ui.domain` on the content item that his `resources/read` handler returns.